To get a report on how an Instagram account's followers are growing, how active its audience is, and which cohort trends can be acted on, a user of the Claude marketplace plugin Instagram Insights – Automations.app has a dedicated skill. That skill works from authorized Instagram Insights data, is read-only like the rest of the plugin, and is named `instagram-audience-growth`.